**Allow on a file deletion request in Claude Cowork**

Clicking **Allow** on a deletion request in Claude Cowork grants more than the removal of one file. While working in a folder on your computer through Claude Desktop, Claude can ask to permanently delete files. The permission you give covers the whole folder for the rest of the session, including files other than the one Claude names in its request. Deleted files can't be restored.